On Claude Platform on AWS, the beta Archive Workspace endpoint is reached at `aws-external-anthropic.$AWS_REGION.api.aws` with a POST signed using AWS SigV4. The `--aws-sigv4` and `--user` options of curl sign it with AWS credentials, and the request adds the headers `x-amz-security-token` and `anthropic-workspace-id`.

```bash
curl https://aws-external-anthropic.$AWS_REGION.api.aws/v1/organizations/workspaces/$WORKSPACE_ID/archive \
    -X POST \
    -H 'anthropic-version: 2026-10-21' \
    --aws-sigv4 "aws:amz:$AWS_REGION:aws-external-anthropic" \
    --user "$AWS_ACCESS_KEY_ID:$AWS_SECRET_ACCESS_KEY" \
    -H "x-amz-security-token: $AWS_SESSION_TOKEN" \
    -H "anthropic-workspace-id: $ANTHROPIC_AWS_WORKSPACE_ID"
```